**Q: My listener for `session_state_changed` went quiet after I upgraded the TypeScript Agent SDK. I assumed those events always come through. Were they removed?**

They weren't removed, but they stopped arriving by default. Version 0.2.83 of the Claude Agent SDK for TypeScript changed `session_state_changed` events to opt-in. You receive them only when this environment variable is set:

```bash
CLAUDE_CODE_EMIT_SESSION_STATE_EVENTS=1
```

If you supply it through `options.env`, remember that version 0.2.113 made that option replace `process.env` for the Claude Code CLI subprocess. Spread the existing environment to keep your other variables:

```ts
env: { ...process.env, CLAUDE_CODE_EMIT_SESSION_STATE_EVENTS: "1" }
```